**Q: We run Claude Code on an ARM server and get `Illegal instruction`. How do I check whether the installer pulled a binary for the wrong CPU?**

An architecture mismatch is one of the two causes of that error, and an x86 binary on an ARM server is an example of it. Print your machine's architecture on macOS or Linux:

```bash
uname -m
```

In PowerShell, use:

```powershell
$env:PROCESSOR_ARCHITECTURE
```

Compare the result with the Claude Code binary you received. If they differ, file a GitHub issue at https://github.com/anthropics/claude-code/issues and include the output. Reinstalling through an alternative method won't help, because it downloads the same native binary. The other cause, a missing SSE4.2 instruction set, applies to x64 Linux.